**Restricted compliance configurations and Claude Tag**

A restricted compliance configuration, such as Zero Data Retention (ZDR), makes Claude Tag unavailable to a Claude organization. Claude Tag, the product that responds to `@Claude` in Slack, retains channel memory and session transcripts, which is why organizations under such a configuration can't use it. No setting lifts the restriction. Questions about the organization's compliance configuration go to the account team.